**System prompt revision for a Claude terminal assistant with web fetch**

An assistant running on `claude-opus-5-6` through the Claude API has a client-side shell tool, meaning a tool that the application executes on the user's computer. A release adds `web_fetch_20260209`. The existing system prompt says only this about tools:

```text
Use the shell to run commands.
```

That line assumes one place to run code. Web fetch, like web search, enables Anthropic's code execution tool automatically, so the assistant now has two: the user's machine and a sandboxed container. Claude has to tell them apart, and this combination is where explicit instructions matter most. The revised prompt adds:

```text
When multiple code execution environments are available, be aware that:
- Variables, files, and state do NOT persist between different execution environments
- Use the code_execution tool for general-purpose computation in Anthropic's sandboxed environment
- Use client-provided execution tools (e.g., bash) when you need access to the user's local system, files, or data
- If you need to pass results between environments, explicitly include outputs in subsequent tool calls rather than assuming shared state
```

The middle two bullets route work. Averaging a list of numbers suits `code_execution`, while opening the user's project folder requires the client shell. The outer two bullets govern handoffs. A value computed in the sandbox exists nowhere on the user's machine, so Claude must place it in the text of the next shell call.

The added environment carries no code execution charge. With `web_fetch_20260209` or `web_search_20260209` (or later versions) in the request, code execution costs nothing apart from standard token charges.